The spArxx.io connector, which brings blockchain timestamping for creative work to Claude and other MCP-enabled AI agents, exposes six tools. Its Claude marketplace listing names them as follows:

```
create_timestamp
get_balance
get_evidence
get_pricing
list_evidence
verify_certificate
```

MCP is the open standard Claude uses for secure, authenticated tool access, and spArxx.io is built on it.